A sales operations analyst is automating her weekly pipeline review. She has notes on query syntax and notes on which deals to check first, and she isn't sure which notes go where.

Anthropic's rule of thumb, from its December 2025 article on skills and MCP servers, sorts them. MCP (Model Context Protocol) servers connect Claude to tools, and their instructions cover how to use the server and its tools correctly. Skills teach Claude workflows, and their instructions cover how to use those tools for a given process or in a multiserver workflow.

Anthropic's example matches her case. A Salesforce MCP server might specify query syntax and API formats. A skill would specify which records to check first, how to cross-reference them against Slack conversations for recent context, and how to structure the output for the team's pipeline review.